An IT technician at a logistics company gets a ticket from an employee: Claude can search her mail but won't send a message. The technician checks and learns that the Microsoft Entra administrator has already given consent for the new permissions, so the cause isn't obvious.

One step is likely still missing. The write tools of Claude's Microsoft 365 connector, which let Claude send email, manage calendar events and update files, need two approvals before members can use them. A Microsoft Entra administrator consents to the updated permission set, and an admin turns the tools on for the organization. Either approval alone is not enough. Since the Entra consent is done, the technician should check whether an admin has turned the write tools on for the company. The feature is for Team and Enterprise accounts.